Port 7844 (TCP/UDP) to the tunnel edge and `api.anthropic.com:443` are the two outbound destinations a host must be able to reach, while nothing is opened inbound. On the software side, the host needs OpenSSL at version 1.1.1 or later plus Docker with Docker Compose, and the user needs a Claude Console role able to manage MCP tunnels. These are the prerequisites of the mcp-tunnels plugin.